# Decision guide: placing people by domain or by group in Claude for Government

Tenant administrators in Claude for Government place people in organizations with routing rules, kept in two separate lists. The choice depends on what distinguishes the people being placed.

**Everyone on an email domain belongs in one organization.** Use an email domain sign-in rule. Sign-in rules run each time a person signs in. The domain is selected from the tenant's verified domains and cannot be typed freely, and the match against the address's domain is exact.

**People should be placed by group.** Use a provisioning rule. These rules run when the agency's directory creates or updates someone through SCIM, the protocol identity providers use to push users and groups. The **Provisioning rules (SCIM)** section appears in the console only once SCIM is connected. Its picker offers the directory groups that the identity provider has synced, so a group that hasn't synced yet is not listed. A saved change takes effect without waiting for the next directory sync, and adding, reordering, or removing provisioning rules can move users who were already placed.

**The organization is right, but the seat tier or group settings come from the wrong group.** Look at the order of the directory groups instead of the routing rules. Groups pushed over SCIM are listed on the Identity and access page with their member counts, and the order set there is the priority for group-level configuration on the Config page and for seat-tier mappings. A seat tier supplies a person's model access and usage limits. Reordering groups can change the tier of a member who belongs to more than one group mapped to a seat tier in their organization, again without waiting for the next sync.